**Tool runner (Claude SDKs, beta)**

The tool runner is a beta feature of the Claude SDKs for TypeScript, Python, Ruby, C#, Go, Java and PHP. You define each tool, a function Claude can request, one time. The runner then handles the entire tool use / tool result loop internally, that is, the exchange in which Claude asks for a call and receives the output. It removes the boilerplate of a manual loop and the chore of handwriting a JSON schema for every function.